Claude Opus 5.5 is priced at $4.00 USD per million input tokens and $20.00 USD per million output tokens on the Claude API. Claude Opus 5.6 carries the same prices. A cost estimate worked out for Claude Opus 5.5, such as Anthropic's estimate for summarizing legal agreements, therefore works as a guide for Claude Opus 5.6. It is a guide and not an exact figure, because token counts can differ between the two models.